**There's a `prev_page` value in my `GET /v1/sessions` response. What parameter do I send it in? Something like `before`?**

Send it as `page`. Claude Managed Agents added backward pagination to session listing on June 30, 2026, when `GET /v1/sessions` began returning a `prev_page` cursor alongside `next_page`. A cursor is a value from one response that marks a position in the list. Take the `prev_page` value and pass it in the `page` parameter of your next `GET /v1/sessions` request, and the API returns the previous page of sessions. For example, a user looking at the third page of results moves back to the second this way.